**Listing External Storage from Terraform**

To read a list of External Storage entries into a Terraform configuration, use the Anthropic Terraform provider (`anthropics/anthropic`, currently a public beta). The results arrive in a read-only attribute list called `items`, where each element carries details such as an ID, a bucket configuration and a status. The data source that produces this list is named `anthropic_beta_external_storages`.

```hcl
data "anthropic_beta_external_storages" "storages" {}

output "storages" {
  value = data.anthropic_beta_external_storages.storages.items
}
```